**`"drop_block"`: a test instrument first, a stopgap second**

`prefix_mismatch_behavior: "drop_block"` makes the API discard Claude Fable 5.2 thinking blocks whose preceding `system`, `tools` or messages changed, instead of returning a 400 error. It needs the `thinking-binding-controls-2026-08-01` beta header. For code that builds its own `messages` array, it doubles as a test: run a session against `claude-fable-5-2`, log `input_transformations`, and fix every `prefix_binding_mismatch` entry. In production the default is `"error"`; keep `"drop_block"` only while repairs are under way, since dropping blocks can raise output tokens.